Who made a chat project, and when, can be read from the rows that the Claude API returns at `GET /v1/organizations/analytics/apps/chat/projects` (Get Chat Project Usage, for Claude Enterprise with a `read:analytics` key). The creator arrives as an object holding `id`, `email_address` and a `type` fixed at `user`, under `created_by`. The RFC 3339 creation time is under `created_at`. Deleting a project before attribution was recorded leaves both fields null. A creator whose account no longer exists also results in a null `created_by`.